The beta Usage and Cost Analytics API is what organizations on Claude Platform on AWS use for usage and cost reports. They use it instead of the Usage and Cost API, the legacy API made of `/v1/organizations/usage_report/messages` and `/v1/organizations/cost_report`. Compared with that legacy API, the Analytics API reports usage and cost with more grouping and filtering dimensions.